**`ANTHROPIC_PROFILE` and its companion variable for customer tokens**

`ANTHROPIC_PROFILE` names the configuration profile that a client uses, and `ANTHROPIC_CONFIG_DIR` gives the configuration directory where that profile lives. Together they direct the Anthropic SDK, Claude Code, or the Claude Agent SDK to a credentials file that holds a Linked billing customer's OAuth access token. All three can read the token from such a file. For a profile called `customer`, set `ANTHROPIC_PROFILE` to `customer` and set `ANTHROPIC_CONFIG_DIR` to the directory that you created in the sandbox. Linked billing is part of Claude Platform OAuth, a Beta Service.